**Network errors during a Linked billing refresh: which are safe?**

*Aren't all network exceptions the same? The request failed either way.*

They differ in whether the refresh token got out. Anthropic's Python sample for Linked billing (Claude Platform OAuth beta) saves an `on_hold` mark before sending, then sorts the first request's failures into two groups:

```python
except (httpx2.ConnectError, httpx2.ConnectTimeout):
    save_tokens(connection_id, tokens)
    raise
except httpx2.TransportError:
    lost = True
```

With `ConnectError` or `ConnectTimeout`, the token never left your process. The sample writes the original `tokens` record back to the secret store, which clears the hold, and re-raises so you can send the refresh later. Any other `TransportError` counts as a lost refresh: `auth.claude.com` may have replaced the token even though no answer reached you, so the hold isn't cleared at that point.